A higher `max_tokens` on retry is the remedy for cut-off JSON in Claude structured outputs. Size it at about twice the output you expect, and include thinking in that estimate. The margin matters because the limit covers more than the returned JSON. Thinking tokens count toward it, and many Claude models have thinking on by default. Output that never appears in the response can count toward the limit as well.